# Post-incident review: one character in a Claude API model setting

**Summary.** After a configuration change, every summarization request to the Claude API returned HTTP 404 with error type `not_found_error`. Retries didn't help, because a 404 is not retryable.

**The change.**

```diff
- "model": "claude-sonnet-4-6"
+ "model": "claude-sonnet-4.6"
```

An engineer had retyped the setting from memory and put a dot where the ID has a hyphen. The Claude API needs the exact ID, so the dotted form failed.

**Why diagnosis was slow.** The message started with `model: claude-sonnet-4.6`, and the responder read it as a sign that the organization had lost access. Nothing in the response could confirm or rule that out. An ID that doesn't exist and a real model closed to the organization get the same `not_found_error`, since the API withholds a model's existence from callers who cannot use it.

**What ended it.** A second responder called `GET /v1/models` to list the models open to the organization. `claude-sonnet-4-6` was listed and the dotted spelling was not, which pointed at the configuration.

**Causes checked and dismissed.** A 404 has three other sources, and each was ruled out: a retired model ID, an existing model that isn't available to the organization, and an invalid API endpoint.

**Actions.**

1. Copy model IDs from the models documentation instead of typing them. Aliases such as `claude-opus-5-6` are accepted as well.
2. Compare any new model setting with the output of `GET /v1/models` before deploying it.
3. List all four 404 causes in the alert text.